Telling an Anthropic skill from a custom one on a returned agent comes down to the entry's `type`. In the sample response, `{"skill_id": "xlsx", "type": "anthropic", "version": "1"}` is an Anthropic skill, while `{"skill_id": "skill_011CZkZFNu9hAbo3jZPRgTmx", "type": "custom", "version": "2"}` is a custom one. Both write the version in quotes, as a string. Such entries form the `skills` field of the agent object from Create Agent, the Claude API's `POST /v1/agents` endpoint in the Managed Agents beta.